A developer wants to rename a shared Datadog dashboard through the API. His first idea is to send only the new title, as he does when updating a monitor.

That would be the wrong pattern here. The `datadog-api` skill's endpoint reference, in Anthropic's claude-tag-plugins repository, marks `PUT /api/v1/dashboard/{id}` as a full replace. What he sends replaces the dashboard instead of being merged into it. Monitors differ, because `PUT /api/v1/monitor/{id}` takes a partial body with only the changed fields.

For a dashboard the sequence has three steps:

1. `GET /api/v1/dashboard/{id}` to fetch the whole document.
2. Change the title in that JSON.
3. `PUT /api/v1/dashboard/{id}` with the whole document.

Notebooks carry the same caveat: `PUT /api/v1/notebooks/{id}` is also a full replacement, so he would GET, mutate and PUT the entire notebook.